**What else does a request need besides the advisor tool definition?**

Defining the tool is only one of two steps when a Messages API request pairs a lower-cost executor model with a more capable advisor model. Because the advisor tool is still in beta, the request must also carry a beta header, the mechanism Claude Platform uses to give access to experimental features before they join the standard API. The required value is:

```
advisor-tool-2026-03-01
```

The Messages API is the API listed against this header.